**Creating a claude.ai connector starting from the terminal**

A remote MCP (Model Context Protocol) server can become a connector on a claude.ai account through a process that starts in the Claude Code CLI and is completed on claude.ai, where the user is sent for the final part. The minimum version is v2.1.332 on Team and Enterprise plans and v2.1.330 otherwise. The `--web` flag on `claude mcp add` does this, followed by a name and the server's URL:

```
claude mcp add --web notion https://mcp.notion.com/mcp
```